**How recent is Claude Mythos 5.1's knowledge? I see two different "cutoff" terms and can't tell which one matters.**

For Claude Mythos 5.1 both dates are June 2026, so you get the same answer either way. The reliable knowledge cutoff is the date through which a model's knowledge is most extensive and reliable, and here that is June 2026. The training data cutoff is listed separately and is June 2026 as well. Take care not to confuse either one with the release date: Claude Mythos 5.1 came out on September 1, 2026, a few months after the cutoff.